The shared guardrails in a Claude for Legal plugin's `CLAUDE.md` must not be removed, according to the repository's contributing guide. Those guardrails are the plugin-level safety net behind each skill's own `SKILL.md` instructions. Although the guide pushes contributors to write correct behavior directly into skills, it is firm that "The net stays," and it adds: "The goal is a skill that doesn't need the net, not a plugin without one."